Granting a service account a role in a workspace through the Claude API means stating which account, which workspace and which role. The account goes in the URL path as the string `service_account_id`. The workspace's tagged ID goes in the body as `workspace_id`, next to `workspace_role` for the role. An `anthropic-version` header may be sent but is optional. These are the parameters of Add Workspace To Service Account (`POST /v1/organizations/service_accounts/{service_account_id}/workspaces`).

```json
{
  "workspace_id": "workspace_id",
  "workspace_role": "workspace_admin"
}
```